Claude Enterprise's MCP tunnel feature gives claude.ai a path to a Model Context Protocol (MCP) server that lives on a private network. The server is registered as a custom connector, and the organization's members use it from claude.ai. Their requests arrive by way of the tunnel stack, a few containers that the organization runs inside its own network. The feature requires the Claude Enterprise plan and has to be turned on by Anthropic for the organization, and some compliance configurations rule it out.